# How to archive a Managed Agents session thread on the Claude API

In the Managed Agents beta, a session thread is an execution thread inside a session. Every session has one primary thread and zero or more child threads. The Archive Session Thread endpoint acts on one thread at a time through `POST /v1/sessions/{session_id}/threads/{thread_id}/archive`.

**1. Gather the two IDs.** The session ID and the thread ID both travel in the URL path. Prefixes help tell them apart: in the example response, the session ID begins with `sesn_`, the thread ID with `sthr_` and the agent ID with `agent_`. The agent ID is not part of the archive URL.

**2. Send the request with curl.** The example call sends no request body.

```bash
curl https://api.anthropic.com/v1/sessions/$SESSION_ID/threads/$THREAD_ID/archive \
    -X POST \
    -H 'Content-Length: 0' \
    -H 'anthropic-version: 2026-10-21' \
    -H 'anthropic-beta: managed-agents-2026-04-01' \
    -H "Authorization: Bearer $ANTHROPIC_API_KEY"
```

At `api.anthropic.com`, this request proves its identity by passing the API key as a bearer token in the `Authorization` header.

**3. Read the result.** Success is HTTP 200, and the reply is the whole thread object, marked `"type": "session_thread"`. It contains `id`, `agent`, `archived_at`, `created_at`, `parent_thread_id`, `session_id`, `stats`, `status`, `updated_at`, `usage` and `workflow_run_id`. The `archived_at` field records when the thread was archived and is null for a thread that is not archived. A null `parent_thread_id` identifies the session's primary thread.